# Who refused the change? Provider checks versus Claude Tag API refusals

When Terraform won't remove or alter a Claude Tag channel, the refusal comes either from Anthropic's Terraform provider or from the Claude Tag API behind it. The API is in beta and serves Claude Enterprise organizations only.

## The provider fails the plan

The channel resource's `deletion_protection` argument defaults to on, even for channels brought in by import. While it is `true`, a plan fails if it comes from `terraform destroy`, a deleted resource block or a changed `slack` argument.

If the goal was only to stop managing the channel, protection can stay on. Use a `removed` block, or run `terraform state rm` and delete the resource block afterward. Protection stops neither, and the channel remains in Claude Tag. Both methods also keep a Bundle target, the resource that attaches a Bundle to a channel or workspace.

## The API refuses a removal

* **Code `slack_channel_enabled`:** Claude is on in the channel. An apply of `enabled = false` has to come first.
* **A `400` without a code:** One of the channel's settings prevents removal through the API, and switching Claude off changes nothing. Release the channel from Terraform as described above, and have an organization owner remove it in claude.ai.

## The API refuses everything except removal

A restricted compliance configuration, zero data retention being one example, blocks three kinds of request: channel setup, Bundle attachment and setting changes. Channel removal goes through even while Claude is on. Skip the `enabled` edit in this case, because it is a setting change that the API refuses.